**Q: Who can manage org plugins in Claude? Any prerequisites?**

On Claude Team and Enterprise plans, Owners and Primary Owners manage the organization's plugins in Organization settings > Plugins & skills. Enterprise plans add one more group: members whose custom role includes managing the organization's libraries can do it too.

There are two prerequisites for plugin marketplaces, which are how owners distribute plugins to members. Cowork has to be enabled for the organization, and so does Skills. Having only one of them turned on is not enough, so check both before you try to add a marketplace.